# Support thread: a nested Java class passes locally, then the Claude API rejects its schema

**Question.** I use structured outputs with the Claude Java SDK and Claude Opus 5.6 (`Model.CLAUDE_OPUS_5_6`). My `Issue` class holds an `Article`. Calling `outputConfig(Issue.class)` raises nothing, but the request fails with a schema error. It began when I tried a different string in `@Schema(format = ...)`. This was the earlier, working version:

```java
import io.swagger.v3.oas.annotations.media.ArraySchema;
import io.swagger.v3.oas.annotations.media.Schema;

static class Article {
    @ArraySchema(minItems = 1)
    public List<String> authors;
    public String title;
    @Schema(format = "date")
    public String publicationDate;
    public int pageCount;
}

static class Issue {
    public String magazine;
    public Article coverStory;
}
```

Is the nesting to blame?

**Answer.** Nesting of this kind is a supported pattern. Holding one class in a field of another is composition, and it produces nested JSON: the article's properties go inside an object named `coverStory`, next to `magazine`.

Look at the format string first. Your schema is checked twice. Local validation runs in the SDK when `outputConfig` derives the schema, without a request. Remote validation runs at the API once the request is received. For constraints, the local check looks for unsupported keywords and doesn't examine the values. `format` is an accepted keyword, so an unsupported value for it can get through locally and still cause a remote error. Restoring `format = "date"` returns you to the version above.

**Follow-up.** Would an unsupported keyword slip through the same way?

**Answer.** No. Local validation catches unsupported constraint keywords. A silent `outputConfig` call tells you nothing about the values in those Swagger annotations.